A 66% pass rate alongside just 3 failed tests out of 45 was the top result in the recorded evaluation of the Claude Cookbook summarization guide, published August 7, 2024. The pass rate follows a rule in that Promptfoo run under which a prompt counted as failing as soon as any single one of its tests failed. Of the two older models compared, Claude 3 Haiku and Claude 3.5 Sonnet, the one that earned this result was Claude 3.5 Sonnet.